**Q: Is there a plugin for Claude that deals with things like Basel, FRTB or Solvency II?**

Yes. Pyvar Regulatory is a plugin listed in the Claude marketplace at claude.com/marketplace/plugins/pyvar-regulatory, and its listing offers 30 functions. The headline summary reads: "30 functions: Basel III/IV, FRTB, ICAAP/SREP, MiFID II, EMIR, Solvency II, CRR2". All three of the frameworks you named appear there, with Basel covered as Basel III/IV. The same summary also names ICAAP/SREP, MiFID II, EMIR and CRR2. The listing describes the functions as regulatory-capital functions, and the page has an "Add to Claude" button.